Take a harness, the application code that assembles Claude API requests, which re-renders its system prompt once, at turn 3 of a ten-turn conversation on Claude Fable 5.2. With `drop_block` set, eight responses come back carrying `input_transformations` entries for dropped thinking. A per-request tally would say eight, yet only one edit happened, and the stale reasoning simply failed again on each replay. The preserved-thinking counting rule, which counts new dropped blocks per conversation instead of entries per request, records this conversation as having one break.